**`tunnel.connectTokenSecret` in earlier revisions**

`tunnel.connectTokenSecret` holds the name of the Secret from which a Helm install of a Claude Enterprise MCP tunnel gets its connect token. Revisions made before a token replacement name the old Secret. During the switch, setting the old name again is the fallback if new pods don't become Ready. That changes when the Owner revokes the old token: from then on, no revision naming an old Secret may be used for a rollback.